**Q: If IP Author runs a freedom-to-operate workflow in Claude, that result counts as a legal opinion I can rely on, correct?**

No. The listing for IP Author, a patent search and analysis plugin in the Claude marketplace, states: "Results are research support, not legal opinions, and should be reviewed by qualified counsel." That statement covers the plugin's results in general and makes no exception for any workflow. A freedom-to-operate result therefore falls under it, as do results from the prior-art, patent-landscape, evidence-of-use and SEP-essentiality workflows. Treat what IP Author produces as research material, and have qualified counsel review it.